**Honestly, I'm stuck. I want Claude Managed Agents to build a dataset, the outcome call insists on a rubric, and I don't have one. Should I fall back to a plain message?**

Keep the outcome. For a single deliverable like a dataset, a missing rubric is no reason to drop it. `rubric` is required on the `user.define_outcome` event in Managed Agents (beta), and there are two ways to get one.

If you have a known-good artifact, such as an earlier dataset you were happy with, have Claude analyze it and turn that analysis into criteria. If you have only the task description, draft a starter rubric from it, comment it as a starter, and tune it. Either way, the criteria need to be explicit, because the grader scores each one independently.